Mei edits video on a Mac and keeps render output on a USB stick. She asks Claude Code to empty the stick's build folder and is surprised that a delete with no recursive flag gets stopped:

```bash
rm /Volumes/USB/build/*
```

This is Claude Code's mounted drive prompt. It appears on macOS, Linux, and WSL when a recursive `rm` targets one of the mounted drive path shapes Claude Code lists, such as `/mnt/c` or `/Volumes/USB/build`. The reason reads:

```text
Dangerous rm operation on mounted drive path: <path>
```

A target ending in `/*` gets the prompt even without the recursive flag, because Claude Code reads Mei's command as a removal of `/Volumes/USB/build`. She can approve the prompt to let the `rm` run. Depending on the permission mode, Claude Code may deny the command instead of asking.